To ask a Claude model many different questions about the same context while caching that context, send the user message to the Claude API as two text blocks instead of one:

```json
"messages": [{"role": "user", "content": [
  {"type": "text", "text": "<shared context>", "cache_control": {"type": "ephemeral"}},
  {"type": "text", "text": "<varying question>"}
]}]
```

Only the shared context carries `"cache_control": {"type": "ephemeral"}`, the marker that sets the cache breakpoint. Since the question changes from request to request, it gets no marker. This prompt caching arrangement is called shared prefix, varying suffix.